**List Skills on Google Cloud (Anthropic managed)**

On Google Cloud (Anthropic managed), the Claude API's beta List Skills endpoint (`GET /v1/skills`) is called through `claude.googleapis.com`. The URL contains the project, the location `global` and the workspace ID, followed by `/invoke/v1/skills`. For authentication, the `Authorization` header carries a bearer token printed by `gcloud auth application-default print-access-token`.

```bash
curl https://claude.googleapis.com/v1/projects/$ANTHROPIC_GOOGLE_CLOUD_PROJECT/locations/global/workspaces/$ANTHROPIC_GOOGLE_CLOUD_WORKSPACE_ID/invoke/v1/skills \
    -H 'anthropic-version: 2026-10-21' \
    -H "Authorization: Bearer $(gcloud auth application-default print-access-token)"
```